**An absolute path to `bun` for Claude Desktop**

An absolute path to `bun` in the Desktop config addresses the case where the Bun executable is not on PATH for the Claude Desktop process:

```json
"command": "/absolute/path/to/bun"
```

A wrong config path produces the same symptom, and on macOS the file is `~/Library/Application Support/Claude/claude_desktop_config.json`. Desktop's MCP logs are the place to look for evidence. These are the checks that the Claude Managed Agents TypeScript MCP server quickstart in anthropics/claude-quickstarts recommends when Desktop shows no `managed-agents` tools.